WooCommerce Customer Support by Chatway, a plugin in the Claude marketplace, is made up of one connector and six skills. The connector is named Chatway and connects to `mcp.chatway.app`. The six skills are `chatway-ai-reply-assistant`, `chatway-connect-channels`, `chatway-customer-context`, `chatway-real-time-events`, `chatway-smart-routing` and `chatway-support-insights`. Each skill covers one part of the support work done on Chatway conversations.